**What two things should I assess before deciding how specific my Skill's instructions are?**

The task's fragility and its variability. In an Agent Skill, the degree of freedom (how much room the instructions leave Claude) should match those two properties.

It helps to picture Claude as a robot exploring a path. Some tasks resemble a narrow bridge with cliffs on both sides, where only one way forward is safe. Those call for low freedom, meaning specific guardrails and exact instructions, as with database migrations that must run in exact sequence. Other tasks resemble an open field with no hazards, where many paths lead to success. Those call for high freedom, meaning general direction and trust in Claude's choice of route, as with code reviews where context determines the best approach.